Role prompting through the system prompt is the starting technique for keeping Claude in character. The system prompt is the instruction text that a developer supplies apart from the user's message, and in a role-based application it defines the role Claude plays and the personality that goes with it. That definition lays a strong foundation for consistent responses. An enterprise chatbot is a typical role-based application. Anthropic's guidance is that holding a character steady in such an application takes deliberate prompting, so the role and personality are written out on purpose.